**Asking Claude to summarize an agent's conversation**

To get a summary that can replace an agent's older messages, send the Claude API one additional request. Include the entire conversation, and reuse the system prompt and tools from the agent's regular requests, since those tell Claude what the agent is working on. What marks it as a summary request is this argument, shown for the Python SDK:

```python
compaction={"type": "summarize"}
```

This is the `compaction` setting of server-side compaction. Because the feature is in beta, add the `compact-2026-09-04` beta header as well.